**`max_jwt_lifetime_seconds` on a federation issuer**

`max_jwt_lifetime_seconds` sets the maximum allowed spread between the `iat` and `exp` claims of assertions from a Claude API federation issuer, an OIDC provider trusted for workload identity federation. It accepts 1 to 176400 seconds (up to 49 hours) and defaults to 3600 (1 hour). Assertions must carry both `iat` and `exp`, and a missing `iat` is rejected. This example allows a two-hour spread:

```json
"max_jwt_lifetime_seconds": 7200
```